**Q: "Require this computer" switched on by itself while I was creating a scheduled task in Claude Cowork. What triggered it?**

You picked a folder. In the **Create scheduled task** modal, which opens from "Set up manually," choosing a folder for Claude to work in turns on **Require this computer**. With it on, the task runs only while your computer is awake and Claude Desktop is open, unlike other Claude Cowork scheduled tasks, which run remotely even when the machine sleeps. The folder field is optional. Not everyone sees this setting, because **Require this computer** is offered only to organizations that have Computer access turned on.